**`environment_id` and restricted pools: requests that go through**

`environment_id` says where Claude Tag sessions run, and it can hold a self-hosted runner pool's `ccpool_` ID. For a Slack channel or workspace on a restricted pool, which only some members may use, a read returns that ID as it would any other. Resending the ID to the level that stores it leaves the environment unchanged. The Claude Tag API (beta, Claude Enterprise organizations only) also allows putting a level on a pool that every member may use, provided that the level isn't on a restricted pool.